**Q: I'm not a lawyer, but I help manage our company's disputes using the Litigation Counsel plugin from anthropics/claude-for-legal. Why would `/matter-update` ask if I've talked to an attorney when I log that we're accepting a settlement?**

That question comes from the settlement-acceptance gate in the litigation-legal plugin's `matter-update` skill. When an update is a settlement acceptance, the skill has Claude read the `## Who's using this` section of the plugin's `CLAUDE.md` file. If the Role recorded there is Non-lawyer, Claude is told to ask whether you have reviewed the settlement with an attorney. The skill explains that accepting a settlement has legal consequences: it resolves claims, typically requires a release, and can affect insurance, tax and related matters. If you answer yes, the update proceeds.